While practicing in a lesson displayed inside her chat, a nursing student asks Claude to comment on the exercise answer she just typed. Claude knows which lesson she opened but not what she wrote.

She is using the Claude Academy connector's interactive card. Exercise input isn't saved, and the card sends it to neither the connector nor Claude, so she must paste it into the chat for feedback. The card does tell Claude which lesson is open when she opens one from inside it; sometimes picking a lesson instead writes a message from her asking Claude to teach it.

The card also calls the connector itself, passing the page's path and the images or exercise code it needs, and these calls are logged like tool calls. In some apps, her browser loads the card's images and fonts directly from academy.claude.com.